Claude Managed Agents does not offer the computer use tool, the feature that lets Claude see a desktop through screenshots and act on it with mouse and keyboard. The tool belongs to the Messages API instead. An application sends its requests to `/v1/messages` and declares the `computer` toolset or tool in the request. For the current toolset, one entry in `tools` is enough:

```json
{"type": "computer_toolset_20260801"}
```

Claude then returns `tool_use` blocks, and the application executes each call in an environment that it controls.